**Q: I support teachers across a whole district, kindergarten through high school. Does the `k12-lesson-plan-creation` skill use one style of science exit ticket for everybody, or does it change with age?**

It changes by grade band. The science guidance for this skill, published in Anthropic's anthropics/k12-teacher-skills repository, describes three versions of the exit ticket, the item that closes the lesson:

- **Grades K–2:** a drawing or an oral prompt.
- **Grades 3–5:** a new small phenomenon, not the one students investigated, which they explain using what they figured out that day.
- **Grades 6–12:** a return to the opening quick-write, with students self-assessing what evidence changed their thinking.

In every band it remains a single item placed as the last phase of the Lesson Sequence.